The published key fingerprints table is the reference for triaging an `axt-verify` signature failure on the beta Access Transparency transparency log. Look up each printed 8-hex-digit key hash. If the checkpoint carries the ECDSA key listed as signing on the run date (on a planned rotation's switch date, old or new, whichever it names) while `axt-verify` trusts a different ECDSA key, install the release with the signing key. Everything else, unlisted hashes included, is a security finding. The ML-DSA-65 hash on checkpoints signed from February 5, 2027 explains nothing unless your release has that key built in.